Automated quality analysis and smart suggestions are two features of cubic, a code review platform built on Claude Sonnet 4. In automated quality analysis, Claude runs comprehensive tests on code changes and checks for bugs and quality issues, learning from codebase patterns and user feedback. In smart suggestions, Claude generates code improvement suggestions when confidence levels are high. Anthropic's case study on cubic describes both.